**Troubleshooting Common Issues in the PDF skill's advanced reference**

The file `skills/pdf/REFERENCE.md`, in Anthropic's anthropics/skills GitHub repository, is the advanced reference for the PDF skill. A skill is a folder of instructions, scripts and resources that Claude loads dynamically for specialized tasks. Under the heading "Troubleshooting Common Issues," the file covers three problems: encrypted PDFs, corrupted PDFs, and text extraction issues with scanned PDFs. Each problem comes with a short code example. The encryption example uses pypdf, the corruption example uses qpdf, and the text extraction example uses pytesseract with pdf2image.